`not-a-profile` is an example of a malformed user profile ID, useful for testing one code path against the Claude API. Send a request with it, then repeat the request with a real `uprof_` ID. A `400` followed by a success shows that the API reads the ID on that path. Success on the first request shows that it doesn't. Counting ID-less end-customer requests in your logs also helps, though logs record what you sent and not what arrived.

```python
client.messages.create(
    model="claude-opus-5-6",
    max_tokens=1024,
    messages=[{"role": "user", "content": "Hello, Claude"}],
    user_profile_id="not-a-profile",
)
```